# Decision Guide: Quality Guidelines or Process Steps in a Claude Prompt?

Anyone adding detail to a prompt for Claude has two main tools. Quality guidelines list the qualities that the output should have. Process steps give the model a specific sequence to follow. The questions below help in choosing between them.

**Do you need consistent, useful output?**
Start with quality guidelines. They work well in almost any prompt, so treat them as the baseline.

**Does the task fall into one of these categories?**

- Troubleshooting a complex problem
- Making a decision
- Critical thinking
- Weighing multiple perspectives

If it does, add process steps, because these are the situations in which they are particularly valuable.

**Is there ground that Claude might skip unless told to cover it?**
Write steps that name it. Suppose the request is to analyze why a sales team's performance fell 30% last quarter. Steps can force Claude to look at market conditions, individual performance, organizational changes and customer feedback. Without specific direction, it might not naturally explore those areas.

**Must you pick only one?**
No. The two approaches are often found together in professional applications. A prompt for the sales analysis could carry steps that name the four areas to examine alongside guidelines that describe the finished report.

| Situation | Approach |
|---|---|
| Almost any prompt | Quality guidelines |
| Troubleshooting, decisions, critical thinking, multiple perspectives | Process steps are particularly valuable |
| Professional applications | Often both together |